The Supersurf plugin for Claude, which covers where and when to surf, holds the Verified developer tier in the Claude marketplace. According to the marketplace, "Verified plugins come from developers whose identity Anthropic has verified." For Supersurf, this means that Anthropic has verified the identity of the developer behind the plugin, who is listed as "system operator".